**Zoom Meeting SDK, React Native, Android: at what point does the language value get picked up?**

During `updateMeetingSetting`. The partner-built Zoom plugin in anthropics/knowledge-work-plugins on GitHub has Android setup notes for its React Native Meeting SDK skill, and they state that the `language` setting is consumed by the native bridge during `updateMeetingSetting`. The native bridge is the layer connecting the React Native code to the native Android side.

When you trace how `language` is handled on Android, `updateMeetingSetting` is therefore the call to look at. The notes present this as an observed setup detail and close with the advice to always verify against your app's own React Native/Gradle/Kotlin compatibility matrix.